Whenever a genealogy research assistant on Claude Fable 5.1 summarizes its older turns to save space, the developer's tally of lost reasoning jumps, even though his script removes duplicates by position.

Position is the flaw. With `drop_block` set, the Claude API's preserved-thinking check drops `thinking` blocks whose earlier conversation was edited and reports each one in `input_transformations` with a `path`. Truncating or compacting the history moves blocks to new indices, so a block that was already counted returns under a different `path` and is counted again.

The replay script `drop_block_probe.py` avoids this. It resolves each `path` to the block in the sent body, keys it by `signature` (`data` for `redacted_thinking`), and still keeps the path in its record:

```text
python3 shared/preserved-thinking-migration/drop_block_probe.py captures/ --yes --json probe.json
```

This replay is billed, and it needs a key from the organization that made the capture.